Giving advanced students extra sources that cover the same argument does not make a real extension, and neither does a restatement or a change limited to notation or vocabulary. A task for the above tier has to demand disciplinary thinking that is new relative to what the at-level student is already doing. Anthropic's `k12-lesson-differentiation` skill directs Claude to apply this check to tiered social studies lessons and calls it the above-level extension quality test, located under rule R7.